# Design note: what compaction needs from the LLM gateway in Claude Desktop on 3P

Compaction is the step in which a Claude Desktop session sends a summary request to condense a long conversation. On 3P (third-party) deployments, requests travel through the organization's LLM gateway, and three gateway behaviors determine whether compaction starts at the right time and finishes.

**The token count comes from `usage`.** A session counts the conversation's tokens from the `usage` object of the latest response. The gateway must return the provider's object unchanged on every response, with `cache_creation_input_tokens` and `cache_read_input_tokens` included. When those cache fields are missing, the session undercounts, and requests reach the provider's limit before the session compacts. To verify this, take one request and compare the `usage` object in the gateway's upstream response log with the one that the client received. The two should be identical.

**The provider's error can be the trigger.** In some cases the provider's too-long error is what triggers compaction. There, the session compacts and retries only if the error reaches it unchanged. The gateway must therefore forward both the provider's status code and its error body as they are whenever the provider rejects a request. Recovery from rejected thinking blocks is affected by the same rule.

**The summary request needs an unbuffered stream.** This request carries the entire conversation, and the provider's SSE (server-sent events) `ping` events can be the only bytes on the connection while the provider processes it. The gateway must stream responses without buffering, pings included. Auto mode verdicts are also affected by unbuffered streaming.